Detecting uploads that carried a Microsoft Purview sensitivity label through the Claude Compliance API requires inspecting the label entries themselves. A check on `type` alone would misfire, since `found` can come with an empty `labels`, and that combination is the one case meaning the file was unlabeled. If an unfamiliar `type` turns up, the label status should be handled as unknown. These rules apply to the `purview_sensitivity_labels` field of the `claude_file_uploaded` activity.